**Create Bundle (Claude Tag, Anthropic beta API)**

Create Bundle adds a Bundle to the organization. In Claude Tag, a Bundle can hold Plugins, GitHub repositories, credentials and domains, but a newly created one grants nothing and is not attached to anything.

```
POST /v1/organizations/claude_tag/bundles
```

Creation has a limit: the request returns 400 if the organization already has 400 or more Bundles.